Dana pulls an older MacBook out of a drawer for a weekend project and asks Homebrew, the package manager, to install Claude Code. It replies `Error: Cask 'claude-code' is unavailable: No Cask with this name exists`, and she starts to doubt she has the name right.

The name is correct. Homebrew keeps a local copy of its cask index, the catalog of apps it can install, and hers dates from before the `claude-code` cask was published. Refreshing the index and trying again solves it:

```bash
brew update
brew install --cask claude-code
```

A stale index has a second, quieter symptom. When Homebrew installs an older Claude Code version than expected, an out-of-date index is usually the reason. Even with a fresh index, the `claude-code` cask follows the stable channel, which typically trails the latest release by about one week.